An in-house developer at an architecture firm launches a new site-review app. It joins without complaint, but the area meant to show video stays completely black.

For a Zoom Video SDK Windows app, the Zoom plugin's troubleshooting guide in Anthropic's knowledge-work-plugins repository names three causes: the camera was not started, the HWND (window handle) is wrong, or the subscription failed silently. Each has a fix:

```cpp
// 1. Start your camera
sdk->getVideoHelper()->startVideo();

// 2. Verify HWND is valid and visible
HWND hwnd = CreateWindow(...);
ShowWindow(hwnd, SW_SHOW);

// 3. Check subscribe return value
ZoomVideoSDKErrors err = canvas->subscribeWithView(hwnd, ...);
if (err != ZoomVideoSDKErrors_Success) {
    std::cout << "Subscribe failed: " << err << std::endl;
}
```

The third step exposes a silent failure by printing the error whenever `subscribeWithView` returns something other than `ZoomVideoSDKErrors_Success`.